An analyst's spreadsheet-cleanup agent already shrinks its history automatically when it gets long. The developer now wants to add a button that forces a shrink right away, keeping the automatic behavior as a safety net.

The tool runner, the beta SDK helper that loops over Claude's tool calls, does not combine the two. It supports compaction at a token threshold, where the API summarizes the conversation at a size the developer can set, and compaction on demand, where the application calls a helper such as `compact_before_next_turn()` (`compactBeforeNextTurn()` in TypeScript). As long as a runner's `context_management` holds a `compact_20260112` entry, that runner is unable to compact on demand.

Each runner should therefore use a single kind. To offer the button, the developer creates the runner without the `compact_20260112` entry and with the beta header that on-demand compaction needs. To keep the automatic behavior, the entry stays and the button goes.